The Zoom Events Tickets endpoints appear in the granular OAuth scopes reference of the Zoom plugin for Claude, in Anthropic's knowledge-work-plugins repository, with four distinct base scopes across five endpoints. Create tickets and Update ticket share `zoom_events:write:ticket`. Get a ticket is mapped to `zoom_events:read:ticket`, List tickets to `zoom_events:read:list_tickets`, and Delete a ticket to `zoom_events:delete:ticket`. Each scope is also listed in a variant ending in `:admin`, for example `zoom_events:write:ticket:admin`.